An observatory's developer is bringing up a Compose stack for a telescope-booking agent. The `setup` service reports an authentication failure, and the developer isn't sure which credential it even uses.

In an MCP tunnel stack (research preview on Claude Platform), that service is the setup component; on Helm the same role is played by a Job. It authenticates to the Tunnels API by exchanging an OIDC JWT through your federation rule. A failed exchange has the same failure modes as in Workload Identity Federation, so five things need checking:

- subject
- audience
- issuer
- JWKS
- lifetime

The Workload Identity Federation guidance titled "Troubleshoot a failed exchange" applies directly. A `403` that comes after a successful exchange is a different problem, caused by the rule's scope or its service account's workspace membership.